A human resources director hears that the marketing group at his company is piloting AI agents and wonders whether a narrow project like that could ever matter to his own department. Cox Communications planned for this kind of carry-over. Speaking to Anthropic in a Q&A dated June 25, 2026, Head of AI Eric Pace discussed the prospect-to-order agentic function Cox was building for B2B marketing, which runs the full lifecycle against an entire segment while humans audit the right parts of the flow. "We want the next three months to show us what the next three years could look like," he said. Pace made wider use conditional on success: once the pattern was proven, Cox would have a template it could take to any department in the company.